The deployment template for a hiking-trail summary service fills in a region for every cloud dependency. Reaching the Claude settings, the developer sees a location variable, assumes it picks where the model runs, and prepares to enter a US region as he did everywhere else.

That field should be left alone. In Claude Models on Google Cloud (Anthropic managed), the location comes from `ANTHROPIC_GOOGLE_CLOUD_LOCATION` and falls back to `global` when unset. Keep it at `global`, either by omitting the variable or by stating it:

```bash
export ANTHROPIC_GOOGLE_CLOUD_LOCATION="global"
```

The location is one of the values in the base URL, and it is separate from where inference runs. Changing it is not the way to choose the place of inference. If the developer wants US-only inference, the control is on the request: set `inference_geo: "us"` on each one.